**Ten retries for a loop with background work (Ruby, PHP, C#, TypeScript)**

If a request to the Claude API fails for good while a tool's work is still running in the background, an async tools loop (slow calls answered with `status: "running"`, results sent later) stops early. Allowing 10 retries guards against a brief overload causing that. Four SDKs take the setting in the line that creates the client.

Ruby:

```ruby
Anthropic::Client.new(max_retries: 10)
```

PHP, inside `requestOptions`:

```php
new Client(requestOptions: ['maxRetries' => 10])
```

C#:

```csharp
AnthropicClient client = new() { MaxRetries = 10 };
```

TypeScript:

```typescript
new Anthropic({ maxRetries: 10 })
```